**Using Claude as a second opinion on my scan**

*I got image files from my knee MRI and I have a Claude API key. Could Claude Opus 5.6 tell me what's wrong before my appointment?*

Don't use it that way. Claude Opus 5.6, like other Claude models, can analyze general medical images, but it is not designed to interpret complex diagnostic scans such as CTs or MRIs. Whatever it outputs should not be considered a substitute for professional medical advice or diagnosis.

A broader rule applies beyond medicine. Always review and verify Claude's image interpretations carefully, and especially so in high-stakes use cases. Tasks that require perfect precision or sensitive image analysis should not be given to Claude without human oversight.